During a late outage, a junior engineer feels awkward asking basic questions in front of everyone. He opens a private Slack conversation with the team's AI assistant, assuming it works the same way there as in the incident channel.

It doesn't. A direct message with Claude in Slack runs on the user's own claude.ai seat, with that user's limits. It does not use the channel's setup for Claude Tag, the @Claude that an Owner provisioned for the team's channels.

Anthropic's On-Call Kit lists this as a gotcha in TAG-SETUP.md and advises doing on-call work in the channel, because that is where the connections and the audit trail live. To investigate the outage with the team's connected tools, he should go back to the on-call channel and mention @Claude there.